Sourcing talent, tracking approvals and pulling workforce insights are the three uses that a Claude marketplace listing gives as examples for its hiring and HR plugin. For each of them, the listing's claim is the same: natural language is turned into real actions across recruiting and HR operations. The plugin is Workable, and the component credited with this is the Workable MCP server, which links an AI assistant to Workable.